**What an endpoint receives from Linear**

A server that handles Linear webhooks has to accept `POST` requests and parse JSON. The body it reads contains the keys `action`, `type`, `actor`, `data`, `updatedFrom`, `url`, `createdAt`, `organizationId`, `webhookId` and `webhookTimestamp`. Each such request is called a delivery, and this ten-key format is the one described for Linear webhook deliveries in the API reference of the `linear-api` skill, part of Anthropic's claude-tag-plugins repository.